# Pre-rollout checklist for Claude for M365 admin controls

Use this list before releasing feature controls for Claude for Excel, PowerPoint, Word, and Outlook on a third-party platform. `disabled_features` is the configuration key that lists features to turn off by slug, and `access_policies` is the key for rules tied to documents.

- [ ] **Each rule is in the right key.** A rule that should apply only to files with certain sensitivity labels goes in `access_policies`. Confirm that such a statement has a resource, since without one it behaves just as `disabled_features` does. The setup wizard commands `/claude-for-msft-365-install:manifest` and `/claude-for-msft-365-install:access-policies` cover both keys fully.
- [ ] **Labels are matched by ID.** Replace `mip_label_name` with `mip_label_guid`. A file saved by Office for the web, Office for Mac, or SharePoint can hold only the ID, and a name-based `deny` statement won't block it.
- [ ] **Sublabels are listed.** A parent label's ID does not match its sublabels, so include each ID you want covered.
- [ ] **Competing lists agree.** A `disabled_features` list from a bootstrap endpoint or your own Entra claims replaces the manifest's, so repeat `auto_open.default_on` in every one. The Enterprise Admin Console can't set that slug, and turning off another feature there replaces the manifest's list for members who sign in to your organization, which drops the slug for them.
- [ ] **Mail expectations are accurate.** `mail.delete` prevents moves to Deleted Items or Junk Email in all permission modes and, in any add-in that has the slug, blocks the Microsoft 365 connector's tools that delete mail. Archiving and filing still work.
- [ ] **Internal search has both halves.** To keep queries on infrastructure you control, disable `web_search` and attach your own search tool, from a server inside your network, through `mcp_servers`. The model then uses your tool.